**An example agent with MCP servers, a vault, a skill, memory and a custom tool**

For a configuration that creates a Claude Managed Agents agent with MCP servers, a vault, a skill, a memory store and a custom tool together, the anthropics/terraform-provider-anthropic repository on GitHub offers a ready example. The credential it needs is an API key or profile for the workspace being targeted. Among its files is a `SKILL.md` for the skill named `backend-conventions`, which lists house rules for a backend monorepo. This example is called `coding-agent`, and it lives in `examples/managed-agents/coding-agent`.